A backend developer named Marek is building a tool that plans and writes a multi-step code change. With the lower-cost Claude models he tested, the output wasn't something he would ship, and he doesn't mind waiting longer for a better answer.

Claude Opus fits this job. Of the three core model families (Opus, Sonnet and Haiku), it is the most capable, and it is meant for deep reasoning, complex analysis, multi-step coding and nuanced writing. The current Opus model is Claude Opus 5, chosen on the Claude API by setting the `model` parameter to `claude-opus-5`.

Claude Opus 5 is also the slowest and highest cost of those three families, so Marek should use it only for tasks that need it. One tier, Claude Fable, sits above Opus in capability and costs more.